**We froze `axt-verify` at one version in a container image. What happens to it after an Access Transparency key replacement?**

It fails with exit status `1` once the key in use is one that your release does not carry. Every `axt-verify` release has its keys built in and never reads a key from the Compliance API, so the new key showing up in the keys endpoint does nothing for a frozen image.

The fix is to run the matching release. When a new key replaces the ECDSA key of the transparency log (beta), Anthropic publishes the release carrying it on the switch date, the same day the key starts signing. Rebuild the image with that release on that date, and the failure clears once it runs.